**When I rebuild a message thread after a fallback reply, do I throw that reply away? And can I drop the fallback beta header?**

Keep both. After a fallback model answers on a Claude API message thread (beta), your next call is a create request carrying the whole conversation: the earlier turns, the fallback model's response, and your next message. The `server-side-fallback-2026-07-01` beta header stays on that request.

Don't assume the rebuild produced a stored thread. Inspect its response the way you inspect every other one, starting with `stop_reason` (`"refusal"` or `"schema_enforcement_failed"`) and then looking in `usage.iterations` for a `fallback_message` entry. Only when that entry is missing can you continue the new thread from the response's `id`.